**Q: I live in Ghostty on my Mac. Will clicking a Claude Code link dump me into Terminal.app?**

It doesn't have to. On macOS, Claude Code remembers the terminal from your most recent interactive session, and the handler for deep links (`claude-cli://` URLs that open Claude Code in a new terminal window) reuses it. The supported terminals are iTerm2, Ghostty, kitty, Alacritty, WezTerm and Terminal.app, so Ghostty is covered.

Because the choice follows the most recent interactive session, it can change: if you last ran `claude` in Terminal.app, that is the terminal a link reuses. When a link opens the wrong one, start `claude` once in the terminal you prefer.